The `cloudflared` service definition in the MCP tunnels quickstart for Claude Platform (research preview) has four settings besides its image:

```yaml
command: tunnel --no-autoupdate run --url http://localhost:8080
environment:
  - TUNNEL_TOKEN
network_mode: "service:mcp-proxy"
restart: unless-stopped
```

`cloudflared` is one of the two tunnel-stack containers; `mcp-proxy` is the other. `TUNNEL_TOKEN` is the variable holding the token copied from the tunnel's **Connection** section in the Claude Console. The 8080 in `--url` corresponds to `listen_addr: ":8080"` in the proxy's config.